For writing mods (plugins whose JavaScript or TypeScript handlers respond to Claude Code events), Claude has a skill called `plugin-authoring`. The skill comes from a built-in Claude Code mod that stays on except when Anthropic has remotely turned installed mods off. To switch it off yourself, run `/plugin`, search for `cc-plugin-plugin-authoring`, and disable it.